**Session histories that Legacy ZDR leaves out**

An organization with a legacy zero data retention (Legacy ZDR) arrangement should know that one kind of Claude Managed Agents data falls outside it. Whenever Anthropic operates the service, each session's history remains with Anthropic up to the point when you delete it. Moving just the sandboxes to your own hosting, the option named self-hosted sandboxes, leaves this unchanged. The data concerned is the session transcript in Anthropic-run Claude Managed Agents.